An identifier beginning with `memstore_` is the value you pass when attaching a memory store (beta) to a Claude Managed Agents session. It comes back as `id`, or `ID` in C# and Go, when the store is created. Creation takes a name plus a description, and the description is written for the agent, which is told through it what the store holds. The Python SDK method is `client.beta.memory_stores.create`:

```python
store = client.beta.memory_stores.create(
    name="Project Conventions",
    description="Conventions the team follows on this project.",
)
print(store.id)
```

C# and Go spell the two inputs `Name` and `Description`.